**Q: I never pick a model in Claude Code, I just leave it on default. We're on Microsoft Foundry and updated to v2.1.354. Did my model change?**

It did if your default was Sonnet 5.5, as on Microsoft Foundry. In Claude Code v2.1.354, `default` changed to resolve to Sonnet 5.6 wherever it had been Sonnet 5.5. Accounts with an Opus default were handled separately in the same release: that default changed to Opus 5.6 on providers where the `opus` alias resolves to Opus 5.6, and only if the account can use that model. Run `/status` in a session to see which model you're on.